A financing has closed, and the senior associate who ran it wants it out of his working list but may need to look back at it for a later conflicts check. With the corporate-legal plugin from Anthropic's claude-for-legal repository, he can run the `matter-workspace` skill's close subcommand with the matter's slug, its short name:

```
/corporate-legal:matter-workspace close <slug>
```

Closing archives the matter and never deletes it. The skill has Claude move the folder `~/.claude/plugins/config/claude-for-legal/corporate-legal/matters/<slug>/` to `matters/_archived/<slug>/` and log the close date in that matter's `history.md`, its dated record of events. The skill's notes state that archiving is not deletion: closed matters stay readable for retention and conflicts purposes, although they are no longer active.